A Claude user who wants to schedule a first social post, review how their social accounts performed over the last 30 days, or learn when to post on each network can find guided skills for those jobs in one marketplace plugin. Metricool Software S.L. made it, and the Claude marketplace lists it under the name Metricool Social Media Management.